Dev, a product manager at a property-viewing company, sees a proposal to build the Android video-tour feature as four separate pieces, one of them on a server. He asks the engineers what the extra structure buys them.

The proposal follows the Meeting SDK Android guide in the Zoom plugin, a partner-built Claude plugin in Anthropic's knowledge-work-plugins repository. That guide splits an app into UI, meeting orchestration, SDK facade and backend signing layers, and it gives three reasons.

First, the split keeps the SDK secret server-side; the backend signing service issues short-lived signatures or JWTs. Second, it prevents the UI from owning auth and security logic, since auth is a step in the orchestration layer's state machine. Third, it enables a deterministic retry policy on failures to join or start a meeting. The engineers can give Dev those three points as the guide's case for the design.